The operations director of a mid-sized design studio watches her designers lose part of every week to repetitive chores, and she wants a published number showing how much of that time another agency won back with AI. TRY, Norway's largest communications group, offers a reference point. According to Anthropic's case study, TRY achieved a 30% reduction in time spent on routine tasks with Claude Enterprise. The case study says the saved time freed teams for higher-value work for customers, specifically creative and strategic work. The 30% figure applies to routine tasks, not to all working hours, and it is the result Anthropic reported for TRY's own teams. She can cite it to her partners as one agency group's outcome with Claude Enterprise.